More than 3,000 developers and data scientists worldwide made up the first group in Bristol Myers Squibb's rollout, by the count in Anthropic's case study "Speeding up new medicine discovery." The rollout relieved them of building and maintaining orchestration and agent infrastructure themselves, leaving their attention for new products. The tool they received was Claude Code.